**Finding SSH sessions that started under `refuse` without a confirmed sandbox**

After an admin sets Claude Desktop's `sshHostSandboxUnavailable` key to `refuse`, some Code sessions over SSH can still run with no confirmed sandbox. The collector marks those whose start included the requirement from Claude Desktop with a value of `true` on the `desktop_ssh_sandbox_check_failed` event. The marker is left off in every other case, so a search for it misses processes that began before the key was in place and sessions that go through a launcher that locates Claude Code. The attribute to search for is `refuse_set`.